The Fathom plugin for Claude gives access to three kinds of meeting material: summaries, transcripts and action items. With that material available, a user can ask questions and build deliverables that are grounded in what was actually said on their calls. Fathom's listing in the Claude marketplace on claude.com describes the plugin's function in these terms.